Claude's role before distribution, in the use case "Checking the administrator's NAV" from Anthropic's guide "The AI investment firm", is to tie every capital-account statement to the NAV pack and flag mismatches. NAV stands for net asset value. The check covers all capital-account statements, and the guide times it so that the mismatches are flagged ahead of distribution.